Optional parameters, nested objects, union types, and a growing number of tools do not act independently when the Claude API compiles schemas for structured outputs. Their interaction can inflate the compiled result out of proportion. A request with far fewer than 256 `strict: true` tools, the explicit limit, can therefore still be too complex. What it runs into are the internal limits on the size of compiled schemas. Note that Claude 5.5 and earlier models have some rules and limits that differ.